A freight brokerage calls Claude through LiteLLM to plan multi-stop truck routes. After the switch from Claude Opus 5 to Claude Opus 5.6, the hardest routes fail with client timeouts, and the dispatcher's screen, which used to stream a running account of the model's reasoning, sits blank until then.

Both symptoms involve thinking summaries, the condensed accounts of the model's reasoning. On Claude Opus 5.6, each summary arrives only after the reasoning ends.

There are two fixes to make:

* **Timeouts:** With LiteLLM, or any client that waits for text, raise the timeout.
* **The screen:** An interface that streams summaries should show progress another way, or replace the summaries with thinking titles. Thinking titles are in beta.

The brokerage could, for example, show its own "planning route" indicator until the summary and the route arrive.